A backend developer starts Opus 5.5 in Claude Code under several names: an alias at his desk, a `[1m]` ID for big repositories, and a provider-specific ID on a cloud account. He plans to write his preferred effort level into his settings once for each spelling.

A single entry covers them. Claude Code stores per-model options under the `modelSettings` key and writes each entry under the model's canonical name, such as `claude-opus-5-5`. It matches that model's alias, date-suffixed IDs, `[1m]` IDs and recognized provider-specific IDs to the same entry:

```json
{
  "modelSettings": {
    "claude-opus-5-5": {
      "effortLevel": "xhigh"
    }
  }
}
```

This also tells him what to look for in the file: after he saves a level while using an alias, the entry appears under the canonical name. For provider-specific IDs, the match covers those that Claude Code recognizes.